To let another person's texts reach the assistant through the iMessage channel plugin for Claude Code, their handle address has to be on the plugin's list of permitted senders. That address is a phone number written in `+country` format, such as `+15551234567`, or an Apple ID email, such as `friend@icloud.com`. The list is kept in `~/.claude/channels/imessage/access.json` as the top-level array named `allowFrom`.

```jsonc
// Handle addresses allowed to reach the assistant.
"allowFrom": ["+15551234567", "friend@icloud.com"],
```